A second-grade math teacher sorts end-of-lesson responses into piles and hesitates: one child wrote 17 + 24 = ? and another wrote 24 + 17 = ?. Do they belong together?

Under the output contract of Anthropic's `k12-lesson-plan-creation` skill, they do. Exit-ticket sort buckets must partition the answers, meaning each example response fits exactly one bucket, and equivalent forms of one answer sit in the same bucket together.

Two neighboring rules cover other parts of her package. Scripts and worked examples are final say-aloud text, with every step decided before it lands on the page, exactly what the teacher says. An answer space mirrors its ask: the rows match the count requested, so a prompt for three answers gets three rows, and every space sits under a prompt naming what goes in it.